# The shape of a List Plugin Marketplaces response

In the Claude Plugins API, which is available to Claude Enterprise organizations only, a plugin marketplace is the place where Plugins live. A successful (200) response to `GET /v1/organizations/plugin_marketplaces` is a JSON object with two top-level fields. The `data` field is an array of plugin marketplace objects, and `next_page` holds either a pagination token or null.

Every entry in `data` carries the same ten fields: `id`, `created_at`, `default_installation_preference`, `last_sync_ended_at`, `last_sync_read_sha`, `name`, `owner`, `source`, `sync_status` and `type`. The `type` field never varies, because its value is always `"plugin_marketplace"`. The `id` begins with the prefix `marketplace_`.

This excerpt shows five of the ten fields for one entry:

```json
{
  "id": "marketplace_01HxQ3v9KpZ2mTn8RwLc4Ys7",
  "default_installation_preference": "auto_install",
  "name": "engineering-tools",
  "owner": {
    "type": "organization"
  },
  "type": "plugin_marketplace"
}
```

The `owner` field identifies the organization, or the member whose personal marketplace it is. Here `{"type": "organization"}` marks `engineering-tools` as owned by the organization. For such a marketplace, `default_installation_preference` is the organization-wide setting that every Plugin in it receives when the Plugin has no setting of its own, and in this entry it is `auto_install`. The other named values are `required`, `available` and `not_available`, and a value the API does not yet name is returned as stored. A member's personal marketplace has null in this field.

The `name` is fixed for the marketplace's lifetime.